**I'm assembling the follow-up Python call by hand after a text editor edit. Does my result go before or after Claude's request in `messages`?**

After it. In Anthropic's `primes.py` example with `claude-opus-5-6`, the order is earlier messages, the `assistant` turn with both its `text` and `tool_use` blocks, then the `user` turn with the `tool_result`. The same `tools` definition is passed again.

```python
response = client.messages.create(
    model="claude-opus-5-6",
    max_tokens=1024,
    tools=[{"type": "text_editor_20250728", "name": "str_replace_based_edit_tool"}],
    messages=[
        # Previous messages...
        {"role": "assistant", "content": [
            {"type": "text", "text": "I found the syntax error in your primes.py file. In the `get_primes` function, there is a missing colon (:) at the end of the for loop line. Let me fix that for you."},
            {"type": "tool_use", "id": "toolu_01PqRsTuVwXyZAbCdEfGh",
             "name": "str_replace_based_edit_tool",
             "input": {"command": "str_replace", "path": "primes.py",
                       "old_str": "    for num in range(2, limit + 1)",
                       "new_str": "    for num in range(2, limit + 1):"}},
        ]},
        {"role": "user", "content": [
            {"type": "tool_result", "tool_use_id": "toolu_01PqRsTuVwXyZAbCdEfGh",
             "content": "Successfully replaced text at exactly one location."},
        ]},
    ],
)
```

`client` is an `anthropic.Anthropic()` instance calling the Messages API.